**Where's the actual reply on a successful batch entry?**

*First week with the Claude API. My Message Batch entry says `:succeeded`, great, but which Ruby attribute has the answer in it, and is there anything else I ought to look at?*

The reply lives in `result.message`. Its `content` is a list of blocks, so collect the text blocks and join them:

```ruby
result = entry.result
if result.type == :succeeded
  text = result.message.content.filter_map { |block| block.text if block.type == :text }.join
  puts "[#{entry.custom_id}] #{result.message.stop_reason}: #{text}"
end
```

Yes, look at `result.message.stop_reason` too, the field that says why the reply ended. In the Claude Ruby SDK, the `:succeeded` type also covers replies that were refused or cut off, so the type alone doesn't tell you the text is a full answer.